**Isn't Claude Cowork just another chatbot where I ask something and get an answer back?**

No, and Anthropic draws exactly that contrast in its June 5, 2026 article introducing the Claude Cowork product guide. The company says most AI tools are conversational: you ask a question and receive an answer, and the job of turning that answer into something useful is still manual. Its examples of that leftover job are building a deck, a doc, a spreadsheet or an email. Anthropic presents Claude Cowork, its knowledge work agent, as different because that manual step is the work you delegate to Claude. With a conversational tool the exchange ends at the answer, while Claude Cowork is meant to carry on to the deliverable.